A build engineer reviews the cleanup commands that run in his Claude Code sessions. Some of them delete paths assembled from shell variables, and he wants to know whether the safety check on removals notices targets that aren't written out as plain paths.

The check in question is Claude Code's dangerous-rm check, and version 2.1.281 widened it. Besides what it caught before, it now also flags a removal aimed at any of three targets: a shell variable followed by a top-level directory name, a variable derived from the working directory, and a target consisting only of backslashes. The first two cover the variable-built paths he was looking at, so removals of those shapes are flagged from 2.1.281 onward.